An investor update for a robotics-simulation startup is being drafted, and someone has written that the product will run on Claude Mythos Preview through the company's Google Cloud project. The developer reviewing the draft asks whether any customer can simply turn that model on.

The sentence needs a condition. Claude Mythos Preview is a research preview, and Claude Models on Google Cloud (Google managed), which Google operates as part of Agent Platform, offers it to invited customers. Without an invitation, the startup shouldn't plan a feature around it. More information is on Anthropic's Project Glasswing page at https://anthropic.com/glasswing.

The developer should also keep the names apart. Claude Mythos 5.2, 5.1 and 5 are separate entries with the IDs `claude-mythos-5-2`, `claude-mythos-5-1` and `claude-mythos-5`, and each of those has limited availability.